The Layer 1 bot server of Agent Battle ("Claude Plays Minecraft"), a workshop in the anthropics/cwc-workshops repository, is a mineflayer bot connected to a vanilla Minecraft server. It exposes an HTTP seam with two endpoints: `GET /state` reports what the bot sees and holds, and `POST /action` tells it what to do. A Claude tool-use loop is meant to drive the bot through those endpoints. The bot server is open-source so that audience members can join the same Minecraft server during demos.